Month end at a subtitle-translation agency brings the same complaint: the accountant's internal ledger of Claude spending never lines up with what Anthropic billed.

Cost reconciliation, meaning matching internal records with Anthropic billing, is one job of the Usage and Cost API, which serves an organization's historical usage and cost data. The agency's developer can put that data to four other uses:

* Getting precise token counts and usage patterns, without depending solely on token counts from responses.
* Monitoring product performance, measuring whether a system change improved it, and setting up alerts.
* Optimizing for rate limits, for example by tuning prompt caching or particular prompts to use allocated capacity efficiently.
* Running deeper analysis than the Claude Console offers.

The API is legacy, supported for Claude Console organizations, and requires Admin API credentials. New integrations should use the Usage and Cost Analytics API, which is in beta.